**Briefing: policy and governance in the MuleSoft MCP server**

*Subject.* The MuleSoft MCP (Model Context Protocol) server, listed in the Claude marketplace, and the part of it that handles policy.

*The listing's overall claim.* MuleSoft's marketplace listing says that the server gives governed access to a whole IT landscape, meaning APIs, agents, MCP servers and large language models (LLMs), in order to speed production-ready AI at scale. "Governed" is the operative word for this briefing.

*The Govern feature.* As the listing describes it, Govern applies and enforces policies across an organization's full landscape. Three examples are named: detection of PII (personally identifiable information), semantic routing and token controls. The listing adds that these policies apply to the infrastructure that the organization already runs.

*Policy and control tools.* Eight of the listed tools carry "policy" or "control" in their names:

- `apply_policy_to_instance`
- `check_policy_conformance`
- `check_control_scope_targets`
- `create_automated_policy_strategy`
- `delete_automated_policy_strategy`
- `fetch_automated_policy_template`
- `create_control`
- `fetch_control_ruleset`

Automated policy strategies have both a create tool and a delete tool on the list, and a template tool accompanies them.

*Governance tools.* Three further tools use the word "governance":

- `fetch_governance_services`
- `fetch_governance_service_report`
- `delete_governance_strategy`

*Caveat.* The marketplace listing gives these tools by name only. Grouping them under policy, control and governance follows the words in their names, and the listing does not describe their parameters or outputs.